**How do I look up one specific project through the Claude Compliance API?**

*I have a project ID and only want that project's information, not a list of everything. Which endpoint should I call?*

Call the "Get project details" endpoint of the Claude Compliance API, `GET /v1/compliance/apps/projects/{project_id}`. You put the project's ID in the path, and the response is a detailed record for that single project.

```bash
curl https://api.anthropic.com/v1/compliance/apps/projects/$PROJECT_ID \
    -H 'anthropic-version: 2026-10-21' \
    -H "Authorization: Bearer $ANTHROPIC_COMPLIANCE_API_KEY"
```

A successful call returns status 200 with a JSON object holding fields such as `name`, `description`, `instructions`, `created_at`, `chats_count` and `is_private`.